**Could someone show a full curl command for changing the hosts on a Claude Tag Bundle Domain? I'm unsure about the headers.**

This call to the Claude API's beta Update Bundle Domain endpoint sets the hosts of a Bundle's network rule:

```bash
curl https://api.anthropic.com/v1/organizations/claude_tag/bundles/$BUNDLE_ID/domains/$DOMAIN_ID \
    -H 'Content-Type: application/json' \
    -H 'anthropic-version: 2026-10-21' \
    -H 'anthropic-beta: experimental-claude-tag-2026-10-21' \
    -H "Authorization: Bearer $ANTHROPIC_API_KEY" \
    -d '{
          "match": {
            "hosts": [
              "example.com",
              "*.example.com"
            ]
          }
        }'
```

Set `BUNDLE_ID` to the Bundle's `capp_` identifier and `DOMAIN_ID` to the rule's `apr_` identifier. The API key travels as a bearer token in the `Authorization` header, and the `anthropic-beta` header carries `experimental-claude-tag-2026-10-21`. Since the body contains only `match.hosts`, the rule's action, methods, path patterns, and ports stay unchanged.